**`web_fetch` and `web_search` run on Anthropic's servers, so my Managed Agents sandbox allowlist shouldn't affect them, right?**

It does affect them. Both tools run on Anthropic's servers, but when a cloud environment in Claude Managed Agents (beta) uses `limited` networking, its `allowed_hosts` list covers them too. The two tools react differently to a host that the list doesn't match:

- `web_fetch` hands the agent an error result for that URL.
- `web_search` leaves that host's results out.

There is a side effect to weigh before you extend the list. Any host you put in `allowed_hosts` so that these tools can use it becomes reachable from the sandbox as well.